# Reply to a feature request: "have the script fetch our new Claude API key"

*Request: extend our key-management script so that it pulls a fresh secret from the Admin API and swaps out our legacy workspace key with no Console visit.*

Part of this is possible, and part is not.

**What the script can see.** The Admin API, which manages an organization on Claude Platform, includes endpoints for organization admins who automate key management. List API Keys and Retrieve API Key are two of them. In place of a key's secret they return a hint with part of the value hidden. The full secret never appears in their responses.

**Where the secret comes from.** Since those endpoints withhold secrets, they cannot hand us a working Developer API key, the kind of key that calls Claude. We obtain one by creating it on the API keys page of the Claude Console, `platform.claude.com/keys/api-keys`.

**One integration is out of scope.** Our service on Claude Platform on AWS does not fit this process, because that platform has its own keys. Those are created in the AWS Console.

**How the script can support the cutover.** Once a personal or service account key is deployed, we retire the workspace key in three moves, and the Admin API's `status` field reflects them:

| Move | Reported `status` of the old key |
|---|---|
| Disable it on the API keys page | `"inactive"` |
| Confirm that requests still succeed | `"inactive"` |
| Delete it | `"archived"` |

Deleting is permanent. Disabling is reversible with **Re-enable**, unless **Allow creating new API keys** is turned off.